**Retrieving a redacted memory version (Claude API, beta)**

A redacted memory version can still be retrieved through the Claude API: the request succeeds. A memory version is one entry in a memory's history within a memory store, a beta feature. In the returned `BetaManagedAgentsMemoryVersion` object, four fields are set to `null`: `content`, `path`, `content_size_bytes` and `content_sha256`. The relevant part of the object looks like this:

```json
{
  "content": null,
  "content_sha256": null,
  "content_size_bytes": null,
  "path": null
}
```